Whenever a coach swaps a training log, a rowing-analysis app throws away the agent's session and builds a new one with the updated set of files. The developer assumed that attachments could only be chosen at the start.

Claude Managed Agents (beta, header `managed-agents-2026-04-01`) has a session resources API for changing files after creation. It adds, lists and removes files on a running session, so the existing session can continue. The Python SDK exposes three methods, where `file` is a Files API upload:

```python
resource = client.beta.sessions.resources.add(
    session.id,
    type="file",
    file_id=file.id,
)

listed = client.beta.sessions.resources.list(session.id)

client.beta.sessions.resources.delete(resource.id, session_id=session.id)
```

Every resource has an `id`, returned when it is added or listed, and `.delete()` takes that value. A session supports at most 500 files.